**Adding a server means editing two tunnel config files**

Making an MCP server reachable through a Claude Enterprise MCP tunnel on Docker Compose takes two edits. The stack's proxy needs the route's name together with the internal address, and the tunnel client needs the name alone. For a server called `search`, the entries look like this:

```yaml
# config/mcp-proxy.yaml
routes:
  search: http://10.0.12.7:9000
```

```yaml
# config/tunnel-client.yaml
servers:
  - name: search
```

The address goes under `routes`, and the matching name goes under `servers`. A tunnel can have more than one install, and an additional install uses routes identical to those that the tunnel already has.